Questions about employment cost and pay map to four tools that Claude gains through a connected Deel account. Take-home pay is the subject of `calculate_take_home_pay`. Employment cost is covered by `calculate_employment_cost`, with `calculate_employment_cost_for_multiple_countries` named for the case of several countries. The comparison of EOR (employer of record) hiring costs with entity hiring costs appears as `calculate_eor_versus_entity_hiring_costs`. These calculation tools are part of the Deel plugin listed in the Claude marketplace.